# Troubleshooting: keys that changed in Claude Code 2.0.70 to 2.0.74

Several December 2025 releases of Claude Code altered keyboard behavior. Each entry below names the version and date of the change.

**Tab no longer toggles thinking.** Version 2.0.72 (December 17, 2025) moved the thinking toggle from Tab to Alt+T to avoid accidental triggers. That release also made @ mention file suggestions about 3× faster in git repositories.

**Enter sent a suggested prompt before I could change it.** Version 2.0.70 (December 15, 2025) made Enter accept a prompt suggestion and submit it immediately. Tab kept its role of accepting the suggestion for editing, so use Tab when you want to revise the text.

**The # shortcut for a quick memory entry is gone.** It was removed in 2.0.70. Tell Claude to edit your CLAUDE.md instead.

**Ctrl-y yanked the wrong text.** Version 2.0.73 (December 19, 2025) added alt-y yank-pop. After a ctrl-y yank, alt-y cycles through the kill ring history, the earlier entries available for yanking. The same version made `[Image #N]` links clickable, opening attached images in the default viewer, and added search filtering by name, description or marketplace to the plugin discover screen.

**I use Kitty, Alacritty, Zed or Warp and want terminal setup.** Version 2.0.74 (December 19, 2025) extended `/terminal-setup` to those four terminals.

**I want syntax highlighting off.** Open `/theme` and press ctrl+t, a toggle that was added in 2.0.74 and also switches highlighting back on.